**After I connected to Remote Control, `/list-agents` lost the directories and one row says `(unnamed session)`. Is Claude now unable to find those sessions?**

Claude's own view is unchanged. While a Claude Code session is connected to Remote Control, the `/list-agents` output shown to you withholds some details about local sessions. Each local session's working directory is left out, and so is any session name that Claude Code can't attribute to a person. A row that ends up with no name reads `(unnamed session)`. Whenever the output lists anything, it closes with a note that details were withheld. None of this alters what Claude sees when it looks for a session to message.